A yoga studio holds the same online class every week, and the owner, Tomás, needs to skip one date for a public holiday while leaving the rest of the series alone. His nephew, who maintains the studio's scheduling script, finds the answer in the Zoom plugin for Claude's meeting-automation guide. According to that guide, one occurrence of a recurring meeting, meaning a single dated instance in the series, is removed with an HTTP DELETE to the same address that deletes an entire meeting. What narrows the request is an added `occurrence_id` query parameter:

```javascript
async function deleteOccurrence(meetingId, occurrenceId) {
  await axios.delete(
    `https://api.zoom.us/v2/meetings/${meetingId}?occurrence_id=${occurrenceId}`,
    { headers: { 'Authorization': `Bearer ${accessToken}` }}
  );
}
```

The script supplies two values: the ID of the recurring meeting and the ID of the holiday session. The resulting URL has the form `https://api.zoom.us/v2/meetings/{meetingId}?occurrence_id={occurrenceId}`.